# How to find out whether the advisor's output hit its token cap

This procedure uses the Python SDK and the Messages API advisor tool, a beta feature through which an executor model gets guidance from an advisor model during generation.

**1. Add `max_tokens` to the tool definition.** Alongside the required `type` (`"advisor_20260301"`), `name` (`"advisor"`) and `model`, supply an integer of 1024 or more. The number covers the advisor's thinking as well as its text, and it applies to each call separately. Without it, the limit is the advisor model's output cap.

```python
import anthropic

client = anthropic.Anthropic()

response = client.beta.messages.create(
    model="claude-sonnet-5",
    max_tokens=16000,
    betas=["advisor-tool-2026-03-01"],
    tools=[
        {
            "type": "advisor_20260301",
            "name": "advisor",
            "model": "claude-opus-5-6",
            "max_tokens": 1024,
        }
    ],
    messages=[{"role": "user", "content": "Plan and write a log rotation script in Go."}],
)
print(response)
```

**2. Locate each `advisor_tool_result` block.** For a successful call, `content.type` is either `advisor_result`, with plaintext in `text`, or `advisor_redacted_result`, with encrypted advice in `encrypted_content`. The choice of advisor model settles the variant, and `claude-opus-5-6` produces the encrypted one.

**3. Read the result's `stop_reason`.** Both variants carry it, so the check works even on advice that the application can't read. A value of `"end_turn"` is typical, and `"max_tokens"` means that the advisor reached the cap. The field describes the advisor's sub-call and draws on the same values as the top-level Messages API `stop_reason`.

**4. Allow for a missing field.** `stop_reason` is present on advisor results only when the tool definition sets `max_tokens`. If that option is removed, both variants omit the field.